**Savings of 83%, 85% and 86% on a triage agent**

Per-session cost on Anthropic's job of triaging 20 issues was $0.51 USD for Claude Sonnet 5.5, $0.57 USD for Claude Sonnet 5 and $1.02 USD for Claude Opus 5.5 at `medium` effort. The uncached equivalents were $3.70, $3.36 and $6.93, for savings of 86%, 83% and 85%. Only the Claude Sonnet 5 comparison came from real on and off runs; the 5.5 models' higher figures charge all recorded input tokens of pause-free, 5-minute-cache sessions at the input price. The Claude API feature behind the difference is prompt caching.